A backend developer got tired of approving every Python script his terminal coding assistant ran, so he added a line to his settings to let them all through. He now wonders whether he is unusual, and how much he actually permitted.

What he wrote is a Bash allow-rule, a Claude Code setting that lets matching shell commands run without a prompt. According to Anthropic, as of June 2026, 49.5% of active Claude Code CLI users had manually created one, and the share was growing roughly 5 percentage points every 5 weeks. Of active CLI users, 5% allowed any shell command outright, and another 43% had interpreter rules like these:

```
Bash(python:*)
Bash(node:*)
```

Anthropic described such interpreter rules as essentially equivalent in practice to allowing any shell command.